**What carries over between runs in the social-content-engine skill**

The social-content-engine skill belongs to Anthropic's small-business plugin, published in the GitHub repository anthropics/knowledge-work-plugins. Among its reference files is `reference/gotchas.md`, a catalogue of common failure modes. Each entry gives a reason the mistake matters, followed by a bad example and a good one. Three of the entries turn on one question: which information should persist from one session to the next, and which should not.

The content calendar should persist. The gotchas file calls it the durable artifact, the thing that makes the skill a content operation and not a campaign generator. A run that begins from a blank calendar forces the owner to approve dates that were already approved, and posts scheduled the previous month can quietly be duplicated or dropped.

The owner's voice should persist as well. Voice fidelity is described as the skill's stated adoption barrier. According to the file, owners do not leave because the graphics are wrong; they leave because a caption reads like a brand account rather than like them. A voice profile shared across the plugin's skills exists for this reason, so that a correction made once holds in every skill.

Prices should not persist. They change between sessions, and since the calendar is long-lived, a number carried over from an earlier run is routinely stale. A wrong price in a public post also cannot be quietly fixed after a hundred people have seen it. The skill therefore instructs Claude to read the Shopify field `variants[].price` fresh for every post that names a number, and never to restate one from memory. When the connector returns no price, Claude is to say that the price is unavailable and ask the owner.